**Q: We run Claude Code through Bedrock. I believe version 2.1.73 still defaulted to Opus 4.1 there, and that picker entries can't point to our own inference profiles. Do I have that right?**

Neither belief holds for 2.1.73. That Claude Code release changed the default Opus model from Opus 4.1 to Opus 4.6 on Bedrock, Vertex and Microsoft Foundry, so Opus 4.1 was the default before 2.1.73 rather than in it.

Version 2.1.73 also added the `modelOverrides` setting, which maps entries in the model picker to custom provider model IDs. Bedrock inference profile ARNs are the example that the changelog gives, which matches your case.